**I've been burned by confident guesses before. When the breakdown chain lists possible causes, how do I know which ones have anything behind them?**

Look for the citations. The breakdown-to-next-report skill in Claude for Manufacturing instructs Claude to cite the specific prior work orders behind every candidate cause, so the technician can read what was actually done last time. A candidate that has no citation is a guess, and it must be labelled as one. The causes come ranked by likelihood, and each is given with three things: the evidence supporting it, the cheapest and fastest test that tells it apart from the other candidates, and the expected fix.